**Fork subagents in Claude Code are on by default only in the terminal, correct?**

That stopped being true with Claude Code 2.1.302. Fork subagents, the kind requested with `subagent_type: "fork"`, were already on by default in the terminal, and 2.1.302 turned them on by default in four more places: `claude -p`, the Agent SDK, the desktop app and VS Code.

You can switch them off with an environment variable:

```bash
CLAUDE_CODE_FORK_SUBAGENT=0
```

One mode stands apart from all of this. `claude mcp serve` never offers fork subagents, according to the 2.1.302 changelog entry.